Security researchers who find and report potential vulnerabilities in good faith do work that Anthropic says it appreciates, and the company names the security of its systems and user data as its top priority. Both statements appear under the heading "Reporting Security Issues" in SECURITY.md, the policy file of the GitHub repository anthropics/claude-tag-plugins, which holds plugins connecting @claude to SaaS services.